When a trial sponsor has no numbering format of its own, the protocol code falls back to `PROTO-[InterventionAcronym]-[Indication]-001`; when the sponsor does have one, that format is used instead. The code is listed together with the name of the product or device and a protocol/amendment number, with "Protocol No.: 001-00" given as an example for a first version. This convention is set by the Step 2 Clinical Protocol Foundation subskill in the clinical-trial-protocol skill, a Claude Code skill in the anthropics/healthcare repository.